A software developer at a small freight company keeps hearing that tiny teams can outperform expectations when they know a narrow field deeply, and she wants a conference talk that makes that case with a concrete result. At Code w/ Claude 2026, the session to look for is titled "The 1% problem: How domain expertise + Claude let a 2-person team hit #1 on a global classification benchmark." Federation's CEO and founder is the presenter. The title names the two ingredients, domain expertise and Claude, along with the team size of two and the first-place result. The session description places the benchmark in trade compliance and identifies it as Alibaba's global HS classification benchmark. She can search the Code w/ Claude 2026 program for "The 1% problem" or for Federation.